Reviewing a colleague's results, a translational scientist spots two problems. The surface marker plots look speckled everywhere, and cells are still grouping by the run they came from.

The troubleshooting table in the totalVI CITE-seq reference, part of the scvi-tools skill in Anthropic's Bio-Research plugin, lists both. It attributes noisy protein signal to background that was not removed, and the fix is `get_normalized_expression` with denoising. The denoised protein is the second value returned:

```python
rna_norm, protein_denoised = model.get_normalized_expression(return_mean=True)
```

Persistent batch effects are attributed to a missing `batch_key`, and the fix is to specify it. That argument names the batch column and is passed when the data is set up for totalVI:

```python
scvi.model.TOTALVI.setup_anndata(
    adata,
    layer="counts",
    protein_expression_obsm_key="protein_expression",
    batch_key="batch"
)
```